A robotics company wants to study how Claude Code sessions went when firmware builds broke. So far the tooling developer has asked engineers to paste their terminal scrollback into a shared folder, with patchy results.

Because the company is a Claude Enterprise organization, the Compliance API can supply these conversations. Sessions that run on a user's machine are called local sessions, and their transcripts come from the messages endpoint. The call needs a Compliance Access Key with the `read:compliance_user_data` scope; an Admin API key gets 403 Forbidden.

```bash
curl --fail-with-body -sS \
  "https://api.anthropic.com/v1/compliance/apps/sessions/local/{session_id}/messages" \
  -H "x-api-key: $ANTHROPIC_COMPLIANCE_ACCESS_KEY" \
  -H "anthropic-version: 2026-10-21"
```

In this cURL command, `{session_id}` is replaced with an ID from the local session list at `/v1/compliance/apps/sessions/local`, for example `clls_01HxKpLmNoPqRsTuVwXyZaBc`. The endpoint is read-only.